Marcus writes backend C++ for a logistics firm and has a token in hand for a Zoom bot. His question is what the first lines of the program should do before any meeting is joined.

The quick start in the meeting-sdk/linux skill of the partner-built Zoom plugin (anthropics/knowledge-work-plugins on GitHub) answers this for the Zoom Meeting SDK for Linux: initialize the library, then authenticate with the JWT generated from the app's Client ID and Secret.

```cpp
#include "zoom_sdk.h"

USING_ZOOM_SDK_NAMESPACE

InitParam init_params;
init_params.strWebDomain = "https://zoom.us";
init_params.enableLogByDefault = true;
init_params.rawdataOpts.audioRawDataMemoryMode = ZoomSDKRawDataMemoryModeHeap;
InitSDK(init_params);

AuthContext auth_ctx;
auth_ctx.jwt_token = your_jwt_token;
CreateAuthService(&auth_service);
auth_service->SDKAuth(auth_ctx);
```

`InitParam` carries the web domain, the logging switch and the memory mode for raw audio, and `InitSDK(init_params)` applies them. The skill recommends heap mode for raw data to avoid stack overflow with large frames. `AuthContext` then holds the JWT, which `SDKAuth` submits.